**An engagement just wrapped up. If I close it in the product-legal plugin's matter workspace, my understanding is that the files are kept rather than wiped. Can you confirm?**

Yes, closing archives the matter and never deletes it. In Anthropic's claude-for-legal product-legal plugin, the command is:

```
/product-legal:matter-workspace close <slug>
```

It moves the matter's folder from `matters/<slug>/` to `matters/_archived/<slug>/`, both under `~/.claude/plugins/config/claude-for-legal/product-legal/`, and logs the close date in the matter's `history.md`. A closed matter is no longer active, but it stays readable. The `matter-workspace` skill gives retention and conflicts purposes as the reason for keeping closed matters available.